Elena, a data engineer, keeps scripts scattered across her home folder. To save time she is about to mount the whole folder, read-only, into the container that runs her Agent SDK agent.

A home directory tends to hold logins for many services, and read-only access is enough to expose them. In Claude Code and Agent SDK deployments, these paths should be excluded or sanitized before mounting:

- `~/.git-credentials` stores Git passwords or tokens in plaintext.
- `~/.aws/credentials` contains AWS access keys.
- `~/.config/gcloud/application_default_credentials.json` holds Google Cloud ADC tokens.
- `~/.azure/` keeps Azure CLI credentials.
- `~/.docker/config.json` has auth tokens for Docker registries.
- `~/.kube/config` carries Kubernetes cluster credentials.

Elena can instead copy just the scripts the agent needs into a separate directory and mount that one, or use `.dockerignore`-style filtering to keep these paths out.